**`inference_geo`: what it selects and when it fails**

`inference_geo` tells Claude Managed Agents which geography should serve the model requests that an agent makes. Two values are valid, `"us"` and `"global"`, and the key is written inside the agent's `model` object next to the model ID:

```json
{"id": "claude-opus-5-6", "inference_geo": "us"}
```

Not every model can be pinned this way. When the key is set on a model that lacks support for geographic inference pinning, the API responds with a 400 error.